A reader of a lease summary may want to see the lease wording behind each term. One connector in the Claude marketplace is built around that link: in the lease abstracts it produces, every term is tied to its highlighted clause. The connector is called CREparser Lease Abstraction, and it can be added to Claude from its marketplace page.